**`turn.complete` as the retry point for mod calls**

A `turn.complete` hook is where a Claude Code mod should make a refused or dropped call again. After the user interrupts a turn, calls that start new work stay refused until the user's next input, and nothing queues or repeats them for the mod. `turn.complete` can also fire before that input, for the interrupted turn itself and for a subagent's turn. A retry made then is refused again, so the mod keeps the arguments for a later `turn.complete`. Apart from `$.prompt.submit` and `$.command.run`, this interruption handling requires Claude Code v2.1.304 or later.